**OK to post a Verification Portal link in a shared support channel?**

*Several customers sit in one chat channel with us. The link was made for one specific user profile, so I assumed nobody else could do anything with it.*

Keep it out of the shared channel. An enrollment link is usable by whoever holds it until it expires, so it should go only to the end customer it was created for.

Be specific about the recipient too. Linking a user profile to an Anthropic organization in the Verification Portal is limited to that organization's admins and owners, so deliver the link to an admin or owner of the customer's Anthropic organization.